At a publishing house, a developer's Model Context Protocol (MCP) server is slow in places that are not tools. Reading the archive resource takes a long time, and one prompt needs heavy processing. She has begun sketching a separate "come back later" scheme for each.

MCP tasks were designed to make such schemes unnecessary. Proposal SEP-1686 (created 2025-10-20) turned down async execution for tools alone because other request types share the need: resources can be expensive to read, prompts can demand complex processing, and sampling requests may involve lengthy user interactions. A different async pattern for each type would fragment the protocol and lead to inconsistent implementations. One task primitive augments any request and is queried by task ID.

The proposal documents the experimental feature in the `2025-11-25` specification. The draft specification relocates tasks to the `io.modelcontextprotocol/tasks` extension.